**Keeping Excel recalculation fast**

Certain formulas cause Excel to recalculate many more cells than others do, and two requests to Claude for M365 help avoid that. If many cells need the current date, have Claude enter it once and point the other cells there; the function for that single cell is TODAY. If a formula has to reach another cell, have Claude write a direct cell reference. The functions being replaced are OFFSET and INDIRECT, since both recalculate every time Excel recalculates.